**Recipe steps come out as one paragraph on Claude Sonnet 5.6**

*Our cooking app inherited a house-style prompt with "no numbered or bulleted lists" in it. On Claude Sonnet 5.6, ingredients and steps arrive as prose, which is awkward at the stove. What's the fix?*

Delete the rule against lists. Claude Sonnet 5.6 follows formatting instructions very closely, so a line forbidding lists in your prompt gets obeyed, and your recipes show the result. When you want lists from this model, the remedy is to take those rules out.

Search the whole prompt, including any long anti-Markdown block copied from elsewhere, since such blocks often contain their own restrictions on ordered and unordered lists. Strict prompts of that kind can, depending on the model, suppress structure that the content needs.